A spreadsheet-analysis product has labeled all customer traffic to the Claude API, yet its usage figures still show an unlabeled portion. The product also has Claude run code.

The developer is reading a usage report from the beta Usage and Cost Analytics API, called with `group_by[]=user_profile_id`. User profiles identify end customers, and the row where `user_profile_id` is `null` holds usage that named none. That row also includes usage that isn't a request, such as code execution container time. Grouping by `product` as well, and ignoring rows whose `product` is `null`, separates it out.

If the report has nothing but a `null` row, it might be omitting the user profiles. Then the developer should check another way: count missing IDs in application logs, test each code path with a malformed ID, inspect a request on the Claude Console **Logs** page, or ask the account team.